If Claude stays silent in a Slack channel that your workspace shares with another company, check whether anyone has enabled it there. With Claude Tag, an Owner or a Claude Tag admin of the Claude organization has to turn Claude on before it will answer in that kind of channel, and its access remains limited afterward. This rule covers Slack Connect channels.